**How is `allow_package_managers` nested in an Anthropic environment resource?**

*I keep guessing at the HCL shape. And what can the container reach once it's set?*

It sits four levels deep, under `config`, `cloud`, `networking` and `limited`. This is the quickstart sandbox for the Anthropic Terraform provider, which is in beta:

```hcl
resource "anthropic_beta_environment" "sandbox" {
  name = "quickstart"

  config = {
    cloud = {
      networking = {
        limited = {
          allow_package_managers = true
        }
      }
    }
  }
}
```

An environment of this kind is an isolated cloud container, the place where a Claude Managed Agents agent's tools run. Limited networking combined with `allow_package_managers = true` leaves the container able to reach package registries and code hosts, and nothing beyond those. Creating the resource requires an organization with access to Claude Managed Agents.